Deleting a session and archiving one are separate requests in the Claude Platform's beta Bedrock API. Deletion is `DELETE /anthropic/v1/sessions/{session_id}` (Delete Session), and archiving is `POST /anthropic/v1/sessions/{session_id}/archive` (Archive Session). Reading or changing a session uses the same path as deletion, with `GET` for Get Session and `POST` for Update Session. Starting a new session or viewing the list happens at `/anthropic/v1/sessions`, through `POST` (Create Session) and `GET` (List Sessions).